A US user on a Pro, Max or Ultra plan who wants to see trends in their fitness data, or check progress toward a goal, can ask Claude on iOS to look at their Apple Health records. Claude reads and interprets what is stored there, but adding or changing an Apple Health entry is not something it can do. Medical questions belong with a licensed professional, as Claude is not a medical device. This capability is Claude's set of health features for iOS, currently in beta and unavailable on other plans or outside the US.